After a busy week, a banker counts nine notable deals in her coverage area and one deal whose reference link leads nowhere. Everything must fit on a single slide. The S&P Global funding-digest skill, in the anthropics/financial-services repository, has a rule for each problem. With more than 6 notable deals, the table shows the top 6, prioritized by deal size, and adds the footnote "+N additional deals not shown." In her case N is 3.

Each row normally links to Capital IQ through a URL of this form:

```
https://www.capitaliq.spglobal.com/web/client?#offering/capitalOfferingProfile?id=<transaction_id>
```

If a `transaction_id` from the funding tool doesn't produce a valid Capital IQ URL, Claude omits the link cell for that row rather than including a broken link.